More than a dozen use case examples, each drawn from inspiration in Anthropic's own work and offered with specific prompts and setup instructions, had been assembled for Claude Tag by late August 2026. Three ways employees use this product, which puts Claude in chat tools such as Slack, were singled out for a closer look: customer-ready collateral, weekly issue reports, and legal review. Aleksandra Todorova covered them on August 28, 2026, in "How Anthropic employees use Claude Tag."